Update Federation Rule is a beta endpoint of the Claude API, called as `POST /v1/organizations/federation_rules/{federation_rule_id}`. It performs a partial update of a workload identity federation rule, the authorization rule that binds an external OIDC identity to Anthropic. The `federation_rule_id` path parameter is a string holding the ID of the rule to change. The request needs an OAuth access token with the `org:admin` scope.

```bash
curl https://api.anthropic.com/v1/organizations/federation_rules/$FEDERATION_RULE_ID \
    -H 'Content-Type: application/json' \
    -H 'anthropic-version: 2026-10-21' \
    -H "Authorization: Bearer $OAUTH_TOKEN" \
    -d '{"description": "Deploy pipeline rule"}'
```